The AI-native SDLC playbook, a Claude Academy course about the software development lifecycle (SDLC), has Claude review every pull request. Human review does not disappear under this approach, because people still review some code by hand. The course explains how Claude's review of each pull request works and which code stays with human reviewers.